Someone who wants answers about their money without opening every banking app and doing the math can securely link their bank and card accounts to Claude and ask in everyday phrasing. Claude gets read-only access to those accounts, and moving, managing, or investing the money is outside what the feature can do. Anthropic calls this feature Personal Finance in Claude.